# Configuration review: `allowedWorkspaceFolders` and network folders

An administrator of Claude Desktop on third-party (3P) wants to stop Windows users from attaching network folders. The `allowedWorkspaceFolders` setting in the managed configuration restricts which paths users may attach as workspace folders: only folders inside a listed root qualify. The proposed Windows value is:

```json
["~/Documents/Claude", "Z:\\Team"]
```

**Comment 1: remove `Z:\\Team`.** This is a mapped network drive. Keeping users away from every network folder requires a list that contains only local folders.

**Comment 2: check where Documents lives.** On these machines Documents is redirected to a file server and kept available through Windows Offline Files, so `~/Documents/Claude` is a network folder too. This is the dangerous kind for tasks. A shell command meant to rename or save a file there can instead remove it from the user's computer and from the file server, whether or not the user ever approved a deletion.

**Suggested value:**

```json
["C:\\ClaudeWork"]
```

Users then work on the `C:` drive and copy finished results to the network folder themselves.

**Comment 3: the macOS profile.** The same change request includes this value for Macs:

```json
[{"path": "~/Documents/Claude"}, {"path": "/Volumes/Shared/Reference", "mode": "ro"}]
```

Claude Desktop on macOS treats network mounts under `/Volumes/` as local folders. With `mode` set to `ro`, the agent can view and search the shared reference folder but cannot modify it in a task in the Claude tab. In Code sessions other than SSH remote sessions, read-only applies to Claude's file tools only and is not enforced for shell commands.